`source_type: "scim"` on a Claude Enterprise group means the group was provisioned by your identity provider, and that provider manages who belongs to it. The Admin API therefore refuses membership edits in both directions. `POST /v1/organizations/rbac_groups/{rbac_group_id}/members` returns 400 for such a group, and so does `DELETE /v1/organizations/rbac_groups/{rbac_group_id}/members/{user_id}`. Reading the group and listing its members still work. Groups marked `direct`, created in claude.ai organization settings or through the API, support both membership requests.